`bundle-artifact.sh`, from Anthropic's web-artifacts-builder skill for claude.ai artifacts, performs four actions when it runs:

```bash
bash scripts/bundle-artifact.sh
```

It installs the bundling dependencies parcel, @parcel/config-default, parcel-resolver-tspaths and html-inline. It creates a `.parcelrc` config with path alias support. It builds the project with Parcel, without source maps. It then uses html-inline to inline all assets into a single HTML file.